A developer at a tutoring company is reading the instructions that Claude follows when it builds short math checks, and before adapting them she wants to know who holds the rights and under what terms the file is offered. The file is `references/math.md`, the math reference of the `k12-check-for-understanding` skill in Anthropic's k12-teacher-skills GitHub repository, and its final line answers her:

```
Copyright 2026 Anthropic, PBC · Copyright 2026 Learning Commons · SPDX-License-Identifier: Apache-2.0
```

There are two copyright notices, both dated 2026, one for Anthropic, PBC and one for Learning Commons. The license is Apache-2.0. The repository's README explains the second name: where noted, materials in the repository were co-developed between Anthropic and Learning Commons, who collaborated to help Claude create classroom materials grounded in academic standards.